Prompts and document content from Excel, PowerPoint, Word, or Outlook go to Anthropic, outside the organization's Enterprise Admin Console settings, when a member uses a personal paid Claude plan in the add-in. Leaving console sign-in off doesn't prevent this, and turning it on doesn't either. A different paid account or organization remains reachable in both states, because Claude for Microsoft 365 accepts it from a member who selects "Log in".